`low` and `medium` effort on Claude Fable 5.2 make the model more likely to end an agentic turn before the work is done. Effort is the setting that controls thinking, tool calls, time, and tokens. For agentic work at either level, add system prompt text telling the model to finish the whole task. The suggested text opens this way:

```text
# Finishing work
Please avoid stopping while you still owe work the user asked for. Be persistent and do not stop unless needed.
```